**Getting from `running` to an updatable state**

While the agent is actively executing, a Claude Managed Agents session (beta) has the status `running` and its tools and MCP servers cannot be updated, because updates need the status `idle`. A developer who prefers not to wait for the work to finish can stop the agent, watch for `idle`, and submit the update afterward. This route does not help when a workflow run is open, since the run survives the stop and keeps blocking the update. The event that stops the agent is `user.interrupt`, sent by itself.